**Reading and changing a Claude Tag bundle's repos in Go**

*New to the Anthropic Go SDK here. I have a bundle ID for a Claude Tag bundle and want to see its repositories, and later change them. Which calls do I need?*

Use the beta resource `client.Beta.Organization.ClaudeTag.Bundles.Repositories`, which lists two methods and no others. Read with `Get`, an HTTP GET, and change with `Update`, an HTTP POST. They share one path, `/v1/organizations/claude_tag/bundles/{bundle_id}/repositories`. Pass your context, the `bundleID` string and the params struct that belongs to the method.

```go
// query: anthropic.BetaOrganizationClaudeTagBundleRepositoryGetParams
repos, err := client.Beta.Organization.ClaudeTag.Bundles.Repositories.Get(ctx, bundleID, query)

// params: anthropic.BetaOrganizationClaudeTagBundleRepositoryUpdateParams
repos, err = client.Beta.Organization.ClaudeTag.Bundles.Repositories.Update(ctx, bundleID, params)
```

In both cases `repos` is a `*anthropic.BetaClaudeTagBundleRepositories`.